**Moving a property listing assistant to a newer model**

A developer runs a tool that drafts and edits apartment listings for a rental agency. Its prompts were tuned for Claude Sonnet 5, and she has blocked out two weeks to rewrite them before switching to Claude Sonnet 5.5.

A full rewrite is probably unnecessary. Prompts written for Claude Sonnet 5 should perform well on Claude Sonnet 5.5 unchanged, and the prompting patterns recommended for Claude Sonnet 5 are still a reasonable place to begin. She can send the existing prompts to Claude Sonnet 5.5 through the Claude API and adjust only where she observes a specific problem.

Her team is also planning a very difficult agent job that runs over many steps for a long time. For the hardest long-horizon work of that kind, an Opus model is a better choice than Claude Sonnet 5.5.